**Using a gcloud access token to remove a finished batch**

An access token printed by `gcloud auth application-default print-access-token` can authorize the removal of a completed Claude Message Batch. The token goes in the `Authorization` header, while the project and workspace IDs are written into the URL itself:

```bash
curl https://claude.googleapis.com/v1/projects/$ANTHROPIC_GOOGLE_CLOUD_PROJECT/locations/global/workspaces/$ANTHROPIC_GOOGLE_CLOUD_WORKSPACE_ID/invoke/v1/messages/batches/$MESSAGE_BATCH_ID \
    -X DELETE \
    -H 'anthropic-version: 2026-10-21' \
    -H "Authorization: Bearer $(gcloud auth application-default print-access-token)"
```

If the batch is still being processed, cancel it before trying to delete it. The request shown is how the beta reference's Delete a Message Batch endpoint is called on Google Cloud (Anthropic managed).